Fifty output tokens per flagged message is the assumption in Anthropic's cost estimate for content moderation with Claude, and that output can be cut further. The prompt decides which fields appear in the JSON response. Anthropic's binary moderation example requests this format:

```
{
"violation": <Boolean field denoting whether the message should be moderated>,
"categories": [Comma-separated list of violated categories],
"explanation": [Optional. Only include if there is a violation.]
}
```

A developer who wants fewer output tokens removes the last of the three, the `explanation` field, from the response that Claude is asked to return.